**Claude Code: "Cloud gateway session expired"**

`Cloud gateway session expired — run /login to reconnect.` is the message Claude Code prints once a Cloud gateway session has run out. Running `/login` reconnects the user. The Claude Code error reference counts it as an authentication error, along with two other gateway messages: `Cloud gateway <url> no longer accepts this session` and `Gateway refused the request`.